Omar leads a three-person team building a Python agent. Some configuration should reach everyone through git, some should stay on one machine, and some reflects his own preferences across all his projects. He is unsure which file holds which.

The Claude Agent SDK distinguishes three setting sources, named in the `setting_sources` list of `ClaudeAgentOptions`:

- `"project"` is `.claude/settings.json`, which is version-controlled and shared with the team.
- `"local"` is `.claude/settings.local.json`, which is gitignored and holds local settings such as hooks, the scripts that run automatically around tool calls.
- `"user"` is `~/.claude/settings.json`, which holds global user settings.

Omar commits the shared configuration to the first file, keeps machine-specific settings in the second and leaves his preferences in the third. To load team and local settings without his personal ones, he writes `setting_sources=["project", "local"]`. Since claude-agent-sdk 0.2, omitting the option loads all of them.